**Q: I ran the last cell of the Claude Cookbook's Slack data analyst bot notebook and it never finishes. Is it hung? And how would I host this for real?**

It's working as designed. The bot, which wraps a Claude Managed Agents analyst in Bolt for Python, starts with this call:

```python
from slack_bolt.adapter.socket_mode import SocketModeHandler

SocketModeHandler(app, os.environ["SLACK_APP_TOKEN"]).start()
```

The call connects to Slack, starts listening and blocks for as long as the bot runs. Stop it with the notebook's interrupt button. `SLACK_APP_TOKEN` is the app-level `xapp-...` token with the `connections:write` scope.

To deploy outside the notebook, copy the code into a `.py` file and run it anywhere that can hold a long-lived WebSocket connection. Socket Mode delivers Slack events over that WebSocket, so the bot needs no public URL.